**Nobody on my team typed `us.anthropic.` anywhere, yet our self-hosted Claude Managed Agents server uses it on Bedrock. Where's it from?**

That prefix is the server's default under `inference.provider: bedrock`. Agents name a model by its Claude API ID, and the server places `us.anthropic.` in front of it. An agent that asks for `claude-opus-5-6` is therefore sent to `us.anthropic.claude-opus-5-6`, which names a cross-region inference profile in Amazon Bedrock.

A different family of profiles is selected with `inference.model_id_prefix` in the settings file:

```yaml
inference:
  provider: bedrock
  region: us-east-1
  model_id_prefix: global.anthropic.
```

After changing it, make sure the signing AWS identity has `bedrock:InvokeModel` and `bedrock:InvokeModelWithResponseStream` on the profiles you now use, then restart your servers.